Fifteen tools, which can be sorted by the first word of their names, make up one Claude marketplace credit listing. A single tool starts with "find": `findEntity`. Four start with "search": `searchAllDocuments`, `searchEntityEarningsCall`, `searchEntityDocuments` and `searchNews`. The other ten start with "getEntity": `getEntityPeers`, `getEntityCreditOpinionSummary`, `getEntityCreditUpgradeDowngradeFactors`, `getEntitySectorOutlook`, `getEntityCountryProfile`, `getEntityRatings`, `getEntityCreditOpinionOutlook`, `getEntitySwot`, `getEntityEsg` and `getEntityScorecard`. This is the tool set of Moody's Credit MCP.